A developer at a telehealth startup that runs on Azure wants to call Claude with patient intake text. He assumes that choosing Azure hosting removes any need for paperwork with Anthropic.

Microsoft Foundry offers Claude models in two hosting options, Hosted on Azure and Hosted on Anthropic, chosen when configuring the model deployment. Anthropic operates the models under both. Anthropic's API accessed through Microsoft Foundry is a HIPAA Eligible Service with either option, as long as the HIPAA configuration is enabled, and either option requires a BAA (business associate agreement) with Anthropic. The developer therefore gets that BAA in place and enables the HIPAA configuration; Anthropic's Trust Center has more detail on implementation.

Eligibility does not extend to Claude Code or Cowork through Microsoft Foundry. They aren't Eligible Services even with the HIPAA configuration enabled, so protected health information (PHI) stays out of those sessions.